**Troubleshooting a Claude Approvals classifier line**

The classifier line is the entry on a pull request where Claude Approvals reports a classifier's answer, and it can go wrong in two ways. If the line still shows no result, wait until the run's time limit is up, then have someone approve the pull request or request changes. If there is no line at all, inspect the rule that names the classifier: it needs a `verdict`, and its `paths` must match the file you changed. Claude Approvals is in public beta on Team and Enterprise plans.